The file secret store of MCP Inspector v2 keeps credentials such as OAuth tokens and client secrets in a `secrets.json` file. It exists for machines that have no OS keychain, and it offers weaker protection than a keychain does. Supplying an encryption key improves it but does not make the two equal: secrets kept in the file store should be treated as a moderate risk even when the file is encrypted.